**Q: The pixel format is called `Format24bppRgb`, but I have a feeling the bytes really go in blue-green-red order when I write converted Zoom video frames. Am I remembering that right?**

You are. The Zoom plugin's WinForms guide for the Zoom Video SDK (anthropics/knowledge-work-plugins) writes each converted pixel in BGR order and notes that this is the bitmap format. Every pixel takes three bytes starting at `y * stride + x * 3`. Blue goes at offset +0, green at +1 and red at +2. Here `rgbPtr` is the pointer obtained from `Scan0` after calling `LockBits` on the bitmap:

```cpp
// Write BGR (bitmap format)
rgbPtr[y * stride + x * 3 + 0] = (byte)B;
rgbPtr[y * stride + x * 3 + 1] = (byte)G;
rgbPtr[y * stride + x * 3 + 2] = (byte)R;
```